**How the scheduled reviewer's runner turns a message stream into log lines**

The Claude Cookbook recipe "Build a scheduled repository reviewer" (published August 26, 2026) uses the Claude Agent SDK for Python to run a read-only review agent unattended. Its runner, `run_review`, loops with `async for message in query(prompt=prompt, options=options)` and pattern-matches two message types.

An `AssistantMessage` carries content blocks. Each `TextBlock` is stripped and, when text remains, printed through `clip`, a helper that caps line length so that one long reply cannot flood a scheduled log. Each `ToolUseBlock` contributes its `name` to a list of attempted tools.

The final `ResultMessage` supplies the record of the run. The runner copies `session_id`, `subtype`, `num_turns` and `total_cost_usd`, counts denials with `len(result.permission_denials or [])`, and stores `structured_output` as the payload only if it is a `dict`.

A second function, `report()`, prints that record. Its summary line starts with the run's label and holds `session=`, `subtype=`, `turns=`, `denials=`, `cost_usd=` and `tools_attempted=`. The cost shows four decimals, or `n/a` when `total_cost_usd` is `None`, and repeated tool names appear once. A `VERDICT:` line follows, then one line per finding. A finding is printed only when its `id`, `file` and `summary` are all strings:

```python
for finding in sequence_of(outcome.payload.get("findings")):
    match finding:
        case {"id": str(finding_id), "file": str(file_path), "summary": str(summary)}:
            print(f" {clip(finding_id)} {clip(file_path)}: {clip(summary)}")
```

Here `sequence_of` returns a list-shaped field's items, or an empty list otherwise.

The `session=` value links one run to the next. The first review runs cold, meaning no `resume` option is set, so the agent reads the whole repository and answers with the first-review schema. It leaves behind a verdict, a set of finding ids, and the `session_id` that the next scheduled run resumes.